**I'm new to this and have never written a database query. Do I need some special search syntax to use Rystad's Ask Analytics in Claude, and where do the answers come from?**

No special syntax is needed. With Rystad Energy's Ask Analytics connector, you ask a question in plain language, and Claude finds the most relevant Rystad documents and supplies their dates and references. According to the connector's listing on the Claude marketplace, this means answers "are grounded in Rystad analysis rather than general web content." The dates and references show which Rystad documents an answer draws on and how recent they are.